There is no waiting period when a standalone Claude Console organization enables the Compliance API. For a standalone organization on the Claude API, the key that follows is a newly created Admin API key for the Activity Feed, rather than a Compliance Access Key. The enabling action itself belongs to an organization admin, who switches on the **Compliance API** toggle found on the Compliance page at `platform.claude.com/data-controls/compliance`.